**The `tools=[...]` argument of `client.beta.sessions.events.tool_runner`**

`tools` lists the Python functions that the Claude Managed Agents session tool runner may execute. Every function is named exactly like the custom tool on the agent that it implements.

```python
import asyncio
from anthropic import beta_async_tool

def slow_suite(path: str) -> str:  # your blocking code
    return "All 42 tests passed."

@beta_async_tool
async def run_tests(test_path: str) -> str:
    return await asyncio.to_thread(slow_suite, test_path)
```

An agent tool called `run_tests` is served by the function above. Async tools must not block, and the same rule holds for `approve()`, the developer's function that decides on paused calls. Both move blocking work into `asyncio.to_thread`.